**`StatusCode` and `ErrorCode()` in the Anthropic Go SDK**

`StatusCode` and `ErrorCode()` identify a linked billing refusal (Claude Platform OAuth, beta) in the Anthropic Go SDK, where one type, `*anthropic.Error`, serves every HTTP error status:

```go
var apiErr *anthropic.Error
if errors.As(err, &apiErr) && apiErr.StatusCode == 403 {
	log.Println(apiErr.ErrorCode())
}
```

The other SDKs have a class per status that covers all errors with that status. Catch it, then read `error_code`, which is `errorCode` in TypeScript, `ErrorCode` in C#, `errorCode()` in Java and `getErrorCode()` in PHP.